Backlog, technical debt, modernization, and experimentation were among the kinds of work that received the capacity Claude Code freed up at four U.S. enterprises, and each of the four redirected capacity in this way. The same companies faced sustained pressure on three fronts: shipping software faster, modernizing aging systems, and doing more with their existing engineers. IDC reported both findings in its Anthropic-sponsored study, the IDC Business Value Solution Brief for Claude Code.